**Q: Does `mcpdo events/stream` check payloads and drop duplicates, or is that all on me?**

It handles both. `mcpdo`, the experimental connection client in the MCP Inspector package, uses the same subscription engine as the Inspector's TUI and web client. That engine provides reconnecting from the last cursor, de-duplication by `eventId`, and payload validation.

Each `event` line states how its payload compared with the event type's schema: `valid`, `invalid` (accompanied by a `payloadError`), or `unchecked`. Payloads are treated as untrusted and are printed only as JSON.

Streaming relies on the MCP Events extension, which is defined only for the 2026-07-28 protocol and later, so it needs a modern connection to a server that advertises the extension.